Two administrators at a hotel group, Aiko and Ben, each rewrote the guidance that Claude follows in the reservations Slack channel on the same afternoon. Both sent their text through the API, Aiko first and Ben ten minutes later. The next morning Aiko finds Ben's wording in place and suspects a bug.

This is the expected behavior. The guidance lives in the `instructions` field of a Claude Tag Bundle, a named set of access that Claude can use in a Slack channel or workspace. With the Update Bundle endpoint of the Claude API's beta Claude Tag organization API, `POST /v1/organizations/claude_tag/bundles/{bundle_id}`, the later of two updates wins. Ben's request came second, so his text stands.

To keep points from both drafts, they agree on one combined text and send it in a single update, within the limit of 10,000 bytes (UTF-8).